**Q: We hit `settings_document_limit_exceeded` on Claude Code managed settings. Surely documents we aren't using don't count toward that limit?**

They do count. In the beta Claude Code Managed Settings API, this HTTP 400 error means the organization has reached its limit of settings documents, counting unused ones. There are several ways to free room. An owner can remove unused documents in claude.ai. Deleting an RBAC Group's settings or clearing the default settings also frees a document, but only if nothing else uses that document.

A second limit can block all of these. Once the organization has also reached its settings history limit, a cap on stored versions of its settings documents, none of these remedies works.